Exactly 20 rows appear in the internal dashboard that Kwame built, although he knows that his company has set up more token issuers than that with its Anthropic organization. He would like to fetch larger batches so that the dashboard makes fewer requests.

Twenty is the default page size of the Claude API's List Federation Issuers endpoint. The optional `limit` query parameter sets the number of results per page and accepts values from 1 to 100:

```bash
curl "https://api.anthropic.com/v1/organizations/federation_issuers?limit=100" \
    -H 'anthropic-version: 2026-10-21' \
    -H "Authorization: Bearer $TOKEN"
```

Since 100 is the maximum, anything beyond that has to be read by passing the response's `next_page` cursor as the `page` parameter. The token in `$TOKEN` must be an `org:admin` OAuth access token, not an Admin API key.